A student named Wei joins the Model Context Protocol (MCP) Discord and sees one participant repeatedly insulting another. Wei considers replying publicly or messaging the person who maintains the code under discussion.

MCP routes Code of Conduct violations along their own escalation path. The first escalation is a Community Moderator, the role responsible for Code of Conduct enforcement and incident handling, with moderation tools on Discord and GitHub Discussions. The second escalation is a Core Maintainer. The response time is immediate, unlike the 5 business days set for technical disagreements.

Wei should report the behavior to a Community Moderator; moderators are listed in `MAINTAINERS.md` in the specification repository. Moderators escalate serious or complex incidents to Core Maintainers. A moderator who is party to an incident recuses, and that incident goes directly to Core Maintainers.